**Skeleton for a streaming turn, please**

*Just want the sequence for one Claude Managed Agents turn with custom tools in Python. I already have `session.id`.*

There are three steps in a fixed order: open the stream, send the `user.message` while the stream is live, then iterate over the events.

```python
with client.beta.sessions.events.stream(session.id) as stream:
    client.beta.sessions.events.send(
        session_id=session.id,
        events=[{
            "type": "user.message",
            "content": [{"type": "text", "text": "Run the test suite."}],
        }],
    )
    for event in stream:
        ...  # handle agent.custom_tool_use, session.status_idle, and so on
```

The `send` call belongs inside the `with` block and above the `for` line. This order applies to the basic loop, which doesn't handle dropped streams or restarts and stops on a tool error or a failed send. A more robust loop that reads the session's history at startup works the other way round, with the `user.message` sent before the loop starts.